**Can a team read the Activity Feed for just its own workspace?**

*So we love tight scoping around here, and every statement gets a workspace ARN. I'd like to do the same for the Compliance API's Activity Feed on Claude Platform on AWS. Doable?*

Not through the ARN. The Activity Feed is the organization-wide audit log, and the IAM action that reads it, `ListComplianceActivities`, is account-scoped. A workspace ARN does nothing for this action, so the statement needs `Resource: "*"`.

Before writing a new statement, look at what the team already has attached. Any managed policy containing the `List*` wildcard includes `ListComplianceActivities`. The route, `GET /v1/compliance/activities`, still returns an error until your organization sets up the Compliance API.